**Q: Interactive sign-in doesn't fit our setup. What else can Claude Desktop use to authenticate to our provider, and can I upload a script to the Enterprise Admin Console?**

Depending on the provider, the **Credential kind** field on the **Connection** page also offers these choices:

- **Identity provider sign-in (OIDC)**: for example, for Amazon Bedrock behind an authenticating proxy.
- **Cloud vendor profile**: an AWS profile or Google Cloud credentials file that you deploy to each device.
- **Helper script**: a credential helper, for a credential that comes from a tool on the device.

The console stores the helper script's path, not the script, so you install it on every device in a folder that only administrators can change. It runs under the user's operating-system account.